Every computer in Ahmed's training room logs in as `student`, so Claude usage from twenty machines looks like one person in his charts. He wants each seat labeled.

Claude Desktop on third-party (3P) sends two identity attributes to the OpenTelemetry collector: `process.owner`, the operating-system login name, and `enduser.id`, the signed-in user's identity. A static value in `otlpResourceAttributes` overrides either one. For one machine, Ahmed could use this value:

```json
{"enduser.id": "training-seat-07", "process.owner": "training-seat-07"}
```

The static `process.owner` replaces the login name. The static `enduser.id` takes precedence over the signed-in identity, so the attribute shows the seat label whoever signs in. It is also still sent when `endUserAttribution`, the key that otherwise removes `enduser.id` from the app and the export, is `false`.